**Comparing TRES Finance reports for past-date balances**

The tres-report-advisor skill, part of the TRES Finance plugin for Claude Code, helps users choose among TRES Finance reports. For balances at a past date it distinguishes two working options and one report that cannot do the job. Time Capsule is the feature that reconstructs balances at an earlier date. A commit is a snapshot of the data collected at a given time.

| Report | How it handles a past date | Needs a commit at that date? |
|---|---|---|
| Asset Balances + Time Capsule | Reconstructs balances and generates a `HISTORICAL_BALANCE` report type in the backend | No |
| Asset Balances - Archives (`ARCHIVED_BALANCES`) | Pulls from an actual commit snapshot | Yes, the snapshot must exist |
| Asset Balances V2 | Does not support Time Capsule | Not usable for historical lookups |

Because Asset Balances V2 lacks Time Capsule, the skill sends historical lookups to either the reconstructed route or the commit-based route. Between those two, it tells Claude to default to Asset Balances with Time Capsule when a user asks for historical balances and does not specifically need commit-based data. Archives is for the user who wants the exact data collected at that time.

A separate caution applies to present-day figures. The Cost Basis Stack report lists lot-level inventory, meaning the individual tax lots, and does not show the current wallet balance. If its quantity differs from the Assets UI, the skill says this is expected, and it names Asset Balances as the source of truth for current balance.